A team using Claude through Microsoft Foundry or Google Cloud picks a Cargo feature and a matching module in the beta Anthropic Rust SDK. Google Cloud has two entries, one for each party that manages the offering.

| Platform | Cargo feature | Module in `anthropic::platforms` |
| --- | --- | --- |
| Microsoft Foundry | `foundry` | `foundry` |
| Claude Models on Google Cloud (Google managed) | `vertex` | `vertex` |
| Claude Models on Google Cloud (Anthropic managed) | `google-cloud` | `google_cloud` |

For Foundry, the feature is enabled with `cargo add anthropic --features foundry`.